Per-message effort, a beta feature of the Claude API, changes the effort level inside a message, which keeps the prompt cache where a top-level `effort` change would invalidate it. Its counterpart for instructions is the mid-conversation system message, used in place of editing the system prompt. Both let an ongoing conversation change course with its cached prefix preserved. Support for each form differs by model, so verify that your model accepts the one you plan to send.